An administrator who plans to give a Claude Platform workspace its own encryption key and adjust data retention afterward has the order backward. The workspace's data retention setting locks when the key is attached, and the attachment can't be undone. The retention choice belongs before that step. The lock is an effect of attaching a customer-managed encryption key (CMEK), meaning a key held in your key management service, to a workspace on Claude Platform.